**Hard prompts time out before any text arrives, easy ones are fine. How do I fix my client?**

*I stream from the Claude API with thinking, and my wrapper gives up if it hasn't seen text recently.*

Change what counts as activity. While Claude thinks, the API keeps the stream open by sending events that carry no text, such as `thinking_delta` events whose `thinking` is an empty string. A timer that resets only on text ignores those events and can expire during long thinking on a working stream.

There are two fixes: reset the timer on every event, whether or not it has text, or raise the timeout. The same advice applies to any proxy between your app and the API that times out while waiting for text.